**When to back off and when to contact support after a routine trigger fails**

An unexpected fault on the server side can interrupt a request that triggers a Claude Code routine, the saved bundle of prompt, repositories and connectors that runs on Claude Code on the web. The caller's first step is to send the request again using exponential backoff, with increasing delays between tries. Should the failure persist, the next step is to give support the request ID. The experimental routine fire endpoint marks this kind of failure with HTTP 500 and the error type `api_error`.